**Pull request description: safeguards for our text editor tool handler**

*Scope.* Our Python service runs Claude's text editor tool (`str_replace_based_edit_tool`, type `text_editor_20250728`, the type for Claude 4 and later models), executing the file commands that Claude sends through the Messages API. This change adds two helpers and one error path.

*1. Backups.*

```python
def backup_file(file_path, backup_dir):
    """Create a backup of a file before editing."""
    backup_name = f"{uuid.uuid4()}-{os.path.basename(file_path)}"
    if os.path.exists(file_path):
        return shutil.copy(file_path, os.path.join(backup_dir, backup_name))
    return None
```

Each copy combines `uuid.uuid4()` with the file's base name. The helper returns the result of `shutil.copy` when the file exists and `None` when it doesn't. Reviewers, please confirm that the configured `backup_dir` is outside the directories Claude can edit.

*2. Post-edit check.*

```python
def verify_changes(file_path):
    """Run tests or checks after making changes."""
    try:
        if file_path.endswith(".py"):
            with open(file_path, "rb") as f:
                ast.parse(f.read(), file_path)
            return "Syntax check passed"
        return "No checks defined for this file type"
    except (OSError, SyntaxError, ValueError) as e:
        return f"Verification failed: {e}"
```

Python files are opened in binary mode and handed to `ast.parse`. Three exception types, `OSError`, `SyntaxError` and `ValueError`, turn into a "Verification failed" string.

*3. Permission failures.* When creating, reading or modifying a file is blocked by permissions, we now answer the tool call with a `tool_result` carrying `"is_error": true` and a message such as "Error: Permission denied. Cannot write to file."

*Known limit.* Only paths ending in `.py` are examined. An edited `README.md` gets "No checks defined for this file type", which means nothing was checked.